**Adding an OAuth MCP server to Claude Code without a prompt**

Some MCP (Model Context Protocol) servers need pre-configured OAuth credentials, including a client secret. When one of them is added to Claude Code using `--client-secret`, an interactive prompt is involved. Supplying the secret through the environment skips that step, and the variable Claude Code reads it from is `MCP_CLIENT_SECRET`.